Just after setting up a JavaScript toolchain, Kofi asks Claude in the Claude Desktop **Code** tab to run his project's tests. Claude reports that it can't find `npm`. Kofi starts pasting full file paths into his prompts as a workaround.

Three checks deal with the cause, whether the missing command is `npm`, `node`, or another CLI tool. He begins in his regular terminal and confirms that the tools work there. Next he looks at his shell profile to see that it sets up PATH properly, since PATH is the environment variable listing where commands are found. Last, he restarts the desktop app, because a restart makes Claude Desktop reload environment variables.